Building on Claude's Messages API raises recurring questions: how to install an SDK and handle its errors, how to call tools (with the beta tool runner where available), how to stream into a chat UI, and how to run offline batches at 50 percent cost. Prompt caching adds more, namely keeping the prefix stable, placing breakpoints and auditing for silent invalidators. Developers also need current model IDs, context window sizes, prices and the mistakes to avoid. One Agent Skill equips Claude for all of these, and it is `claude-api`.